A growth analyst at a subscription business is asked whether swapping the model behind an AI feature could keep more customers around, or whether better test scores stay in the lab. She looks for a company that measured the effect after launch.

Apollo, the sales engagement platform, reported one. After Claude 3.5 Haiku won Apollo's blind test of models, the company put it into production. Tyler Phillips, Apollo's AI Product Lead, said: "When we deployed it in production, we saw a drastic retention spike, from 20% to 23%, solely driven by the model change." The claim that the model change alone caused the rise is Phillips's. Anthropic's customer story about Apollo summarized the result as a 15% increase in customer retention rates.